**Omitting `breakPromptCache` in a Claude Code mod**

`breakPromptCache: true`, available from Claude Code v2.1.321, is the field that lets a mod's `prompt.section` or `tool.describe` hook get changed text into a running conversation. When the hook leaves it out, Claude keeps reading the text saved with the conversation for a system prompt section or a tool loaded upfront. That continues until a new conversation or a compaction. Earlier versions differed: from v2.1.299 until v2.1.321, a running conversation got the changed text on the next turn.